**How to print Claude's thinking text with the TypeScript SDK**

Extended thinking in the Claude API returns reasoning in content blocks of type `thinking`, next to the `text` blocks that hold the answer. Four steps get both onto the console with Claude Opus 5.6.

1. **Select adaptive thinking.** Set `type: "adaptive"`. It is the recommended mode on Opus 4.6+, Sonnet 4.6+, and Fable / Mythos 5/5.1/5.2, where it takes the place of a `budget_tokens` budget.
2. **Opt in to visible text.** Add `display: "summarized"`. On Fable 5/5.1/5.2, Mythos 5/5.1/5.2, Opus 4.7+, and Sonnet 5+, display defaults to omitted, which leaves the thinking text empty.
3. **Pick an effort level.** `output_config.effort` accepts `low`, `medium`, `high`, `xhigh`, or `max`.
4. **Branch on block type.** `response.content` is a discriminated union, so check `block.type` before reading a field.

```typescript
import Anthropic from "@anthropic-ai/sdk";

const client = new Anthropic();

const response = await client.messages.create({
  model: "claude-opus-5-6",
  max_tokens: 16000,
  thinking: { type: "adaptive", display: "summarized" },
  output_config: { effort: "high" },
  messages: [{ role: "user", content: "What is 27 * 453?" }],
});

for (const block of response.content) {
  if (block.type === "thinking") {
    console.log("Thinking:", block.thinking);
  } else if (block.type === "text") {
    console.log("Response:", block.text);
  }
}
```

A thinking block stores its content in `block.thinking`, and a text block stores it in `block.text`. If the `Thinking:` line prints with nothing after it, check that step 2 was done, since empty text is the default on the models listed there.